The access token that Anthropic issues after App Attest verification, used by the beta Claude for Foundation Models Swift package, is narrow by construction. It is scoped to your workspace, lasts 1 hour, and permits just two operations: sending messages and counting tokens. It says nothing about the end user, since App Attest identifies the app and not the person holding the device. Any logic that depends on who the user is belongs in your app.